# Variations on a Baseline: Adapting a Context Editing Configuration

Context editing is a beta Claude API feature that clears chosen content from a conversation before Claude reads it. A useful baseline for a web search request clears both thinking blocks and tool results. In the Python SDK these arguments go to `client.beta.messages.create`:

```python
betas=["context-management-2025-06-27"],
context_management={
    "edits": [
        {"type": "clear_thinking_20251015", "keep": {"type": "thinking_turns", "value": 2}},
        {
            "type": "clear_tool_uses_20250919",
            "trigger": {"type": "input_tokens", "value": 50000},
            "keep": {"type": "tool_uses", "value": 5},
        },
    ]
},
```

As written, thinking is retained for 2 turns, and the 5 latest tool uses are retained once the prompt goes above 50,000 input tokens. Each requirement below is met by editing the second entry, while the thinking entry stays first, as it must.

**"Search results must stay available."** Add `"exclude_tools": ["web_search"]`. No tool is excluded by default. Once a name is listed, neither that tool's uses nor its results are ever cleared, so they continue to occupy context.

**"Start clearing based on activity, not size."** Change the unit of `trigger`. It accepts `tool_uses` as well as `input_tokens`, so the threshold can count tool uses in place of prompt tokens.

**"Don't break the prompt cache for a tiny gain."** Add `"clear_at_least": {"type": "input_tokens", "value": 5000}`. Clearing tool results invalidates cached prefixes, and this option, which has no default value, demands a minimum payoff. If the API finds that it can't clear 5,000 tokens, it leaves the tool results alone for that request, even above the 50,000-token trigger.

The first and third variations interact: excluding a tool removes its results from what can be cleared, which leaves fewer tokens available to meet the minimum.